Rows at their native grain come from the plan, output and downtime exports. The freshness picture and the classified mismatches come from the consolidated dataset that `data-consolidate` emits. One skill in the claude-for-manufacturing plugin draws on both, with the dataset as its primary input and the three exports read beside it. Each input contributes something different, so the exports are not serving as a second opinion. That skill is `daily-production-report`.